**Q: My Claude plugin keeps hitting context limits on a long review that reads from several tools. What should I change?**

Consider adding sub-agents, the specialized helpers a Claude plugin can include for complex work. Your task shows both of the signs that point to them: the workflow pulls from several tools at once, and it regularly runs into context limits because too much is processed in a single pass. Either sign alone is reason to think about them.

Sub-agents let Claude divide the job across separate context windows, since each helper gets its own focus and a fresh window. You can tell Claude about the problem so that it can update the plugin, which you then save again.